**Out of the box, how big is the coding gap between Claude Opus 5.5 and Claude Sonnet 5.5, and what does it cost?**

About 5 percentage points, for roughly double the spend. On Anthropic's 478-problem SWE-bench Pro subset, Claude Opus 5.5 solved about 5 points more tasks than Claude Sonnet 5.5 at about twice the cost, with two runs pooled for each model.

"Out of the box" means different effort settings for the two: Opus 5.5 defaults to `medium`, while Sonnet 5.5 defaults to `high`. At those settings Opus 5.5 also did slightly more work per task than Sonnet 5.5. The subset was chosen for compatibility with Anthropic's evaluation harness, so its scores cannot be set against the public leaderboard.